**"Confirm Lifecycle Order" in the Contact Center Web runbook**

"Confirm Lifecycle Order" is step 3 of the Contact Center Web 5-Minute Preflight Runbook in the partner-built Zoom plugin (Anthropic's knowledge-work-plugins repository). It gives this sequence for a Zoom Contact Center integration:

1. Initialize SDK context early.
2. Get channel service and register listeners/delegates before actions.
3. Authenticate/login where required.
4. Start/fetch channel UI and handle engagement status transitions.